An old copy of the Claude CLI binary (the agent helper) does not always keep conversations and tasks running after a failed download. In Claude Desktop 19.28495.1 or later on third-party (3P), a copy that is too old gives the same result as having no copy: they fail to start. A device has a new enough copy if a download succeeded there in Claude Desktop 3.1623.4 or later. The version required for the fallback is Claude Code 2.1.308 or later.